**Q: My Zod schema gets rejected by the Claude Agent SDK in TypeScript. I'm calling `z.toJSONSchema(MySchema)` with no options. What's wrong?**

The likely cause is the JSON Schema version. For structured outputs, the Claude Agent SDK validates schemas with JSON Schema draft-07, and it rejects any schema that declares a newer version. Zod's default target is draft 2020-12, which is newer, so the default conversion doesn't fit. Pass `target: "draft-7"` when you convert:

```typescript
import { z } from "zod";

const MySchema = z.object({ summary: z.string() });

const schema = z.toJSONSchema(MySchema, { target: "draft-7" });
```

The target string is spelled `"draft-7"`. Hand the converted `schema` to `query()` through the `outputFormat` option as `{ type: "json_schema", schema }`.